`custom_ca_configured` and `client_tls_credential_id` are the two certificate fields on the Compliance API activity `ccr_agent_proxy_destination_created`, which records a new Claude Code agent proxy destination (a server to which a rule can send a session's allowed outbound requests). The boolean `custom_ca_configured` reports whether the destination has a certificate authority bundle configured for checking its server certificate. The optional `client_tls_credential_id` identifies the managed credential, such as "apc_01HX...", that is presented as the client certificate on connections to the destination. It is unset when no client certificate is presented.